A freelance developer wants a client's codebase checked every night while she sleeps, with a log that shows in the morning whether anything failed. So far she has been starting the review by hand whenever she remembers.

The Claude Cookbook's `scheduled_review.py` (Claude Agent SDK for Python) is meant to run from cron. After one successful manual run, she opens `crontab -e` as the same user and adds this entry for 02:00:

```
0 2 * * * cd /srv/reviewer && . ./reviewer.env && flock -n -E 99 .review.lock .venv/bin/python scheduled_review.py /path/to/your/repo >> /srv/reviewer/review.log 2>&1 || echo "REVIEW-RUN-EXIT: $?" >> /srv/reviewer/review.log
```

The tail after `||` turns a failing exit status into a `REVIEW-RUN-EXIT` line. Both redirects use the log's absolute path, so nothing lands relative to wherever cron starts. Findings quote repository content, which means `review.log` needs the same handling as the repository it reviews, along with normal log rotation.